With Atlassian Teamwork Graph CLI, a Claude Code plugin, users work across their Atlassian ecosystem in natural language without switching tools. Its marketplace listing names five tasks that can be done from a coding session: drafting Jira issues from a PR (pull request), looking up related Confluence docs, summarizing the week's work, surfacing risks and dependencies, and linking issues to epics.